**Error logs are clean but a call is absent**

On models later than Claude 5.5, a successful Claude API response may carry fewer tool calls than the developer anticipated, and nothing is reported as an error. Two causes can produce this: a call whose input didn't fit its schema, and a call addressed to a client tool that wasn't part of the request. The behavior belongs to strict tool use, enabled with `strict: true` on the tool definitions.